Agent Proxy injects credentials for Claude Tag, Claude's Slack agent, at the network boundary, and it also blocks requests. A request is blocked when it matches no credential, no domain entry, and nothing in the environment's network access. GitHub API requests and git operations are the exception, because a separate GitHub proxy handles them. In an Anthropic-hosted environment, private IP ranges and cloud metadata endpoints stay blocked regardless.